A university lecturer preparing a class on AI costs wants to contrast a powerful model with a fast, cheap one from the same launch, including what it cost to store and reuse long prompts.

Anthropic's prompt caching announcement supplies the comparison. Prompt caching stores frequently used context between API calls; a cache write stores it and a cache read reuses it. Prices were per million tokens (MTok). Claude 3 Opus, described as a powerful model for complex tasks, cost $15/MTok input, $18.75/MTok cache write, $1.50/MTok cache read and $75/MTok output. Claude 3 Haiku, described as the fastest, most cost-effective model, cost $0.25/MTok input, $0.30/MTok cache write, $0.03/MTok cache read and $1.25/MTok output. Both models had a 200K context window, so the lecturer can hold that constant while comparing prices.